**Q: Swift dev. Does Claude plug into Apple's Foundation Models framework, or should I route everything through the OpenAI SDK?**

Claude plugs in directly. Apple Foundation Models, listed among the Messages API features, is a Swift package that makes Claude available as a language model in Apple's Foundation Models framework.

The OpenAI route does exist, with a caveat about its purpose. OpenAI SDK compatibility is a compatibility layer that lets you call the Claude API with the OpenAI SDK, and it is meant for testing and comparing models. It suits checking Claude against another model with existing OpenAI SDK code. For using Claude inside Apple's framework from Swift, the package is the matching tool.